**We've been comparing models purely on what each answer costs us. I heard Deloitte also counts the people time that goes into cleanup. Is that right?**

Yes. When Deloitte evaluates models such as Claude Opus 5.5 on code review and business analysis, it includes the time people spend reviewing and correcting the model's work. Carl Bennett, CIO of Deloitte Consulting LLP, explained the reasoning: "If we pay less for an answer but have to run it again or spend more time fixing it, the job can still cost us more." On Deloitte's accounting, then, a cheaper response is not necessarily a cheaper job, because reruns and human fixes add to the total.